**Q: Claude in Chrome asks my permission on every single Mixpanel page. It's slowing everything down. Can I stop that?**

Yes. Go to Settings → Permissions and enable "Always allow actions on this site" for Mixpanel. You can do the same for Amplitude and for other work tools that you trust. This gives Claude in Chrome persistent access to those sites, which speeds up multi-page navigation significantly when it moves through several dashboards and reports to collect metrics. The setting is meant for trusted work tools, so turn it on for those.